`Refusing to use <path> as an isolation worktree` opens a Claude Code error that reports a failed identity check. Before adopting a directory as the isolated checkout for a session or a subagent, Claude Code examines the directory's git identity, and this error means it declined the directory. A worktree here is a separate git working directory with its own files and branch. The check applies in three situations: when Claude Code creates the worktree, when it enters an existing one, and when it reuses one from an earlier run.